**What's the explicit way to say "no async tools"?**

*I prefer configs where every option is written out. For a Claude Managed Agents session that shouldn't have async tools, what value goes in the field?*

Use the disabled object in the create-session request:

```json
"async_tools": {"type": "disabled"}
```

Leaving the field out works too, and either way the response has `{"type": "disabled"}`. The value to avoid is this one, which the Managed Agents API (beta) rejects with a 400 at session creation:

```json
"async_tools": null
```

If a template or config layer in your code turns empty options into `null`, make it drop the key or write the disabled object instead.